**I assume `/standup` in the Engineering plugin is useless until I hook up my repo and ticket system. Right?**

No. The `/standup` skill, from the Engineering plugin in Anthropic's `knowledge-work-plugins` repository, has a standalone mode that it labels "always works", and that mode needs no connectors. You tell Claude what you worked on, and the skill has Claude structure it as a daily standup in yesterday / today / blockers format. The skill also directs Claude to keep the result concise and action-oriented. Connecting your tools gives Claude more to draw on, such as commits and ticket changes, but a description in your own words is enough to get an update.